# Questions Owners Might Ask About build-connector

These answers reflect the build-connector skill in Anthropic's Small Business plugin, which guides Claude in connecting a business's tools.

**Why might Claude suggest a daily file when a live connection sounds better?**
The skill holds that "A daily CSV that always works beats a live API that breaks quarterly." It defines the owner's real requirement as a morning brief that is right. Whether the integration is elegant does not enter into that requirement.

**Why might Claude ask me to export something by hand?**
This comes up when the remaining automated option is a screen-level workaround, which depends on the vendor's interface and breaks when that interface changes. The skill has Claude ask, "can you export this manually once a week?" and describe the option as "Less clever, but it'll still work next year." The skill says that recommending the manual export over the fragile automation is usually the right call and that owners respect hearing it.

**Why can't I just ask Claude to connect a tool?**
A request like "Connect ServiceTrade" has no definition of done. The skill prefers a scope such as "Pull open work orders daily, with customer, description, and assignee, so they appear in the morning brief." That version can be built quickly and tested against an answer that is already known. Whatever method is used, Claude is instructed to build only the scoped piece.

**What if I need more data from the tool later?**
More endpoints can be added when something calls for them. The skill advises against building the whole API surface up front, because the business would then be securing and maintaining code that nothing uses.